Porting a translation agency's quoting tool from Python to TypeScript, a developer reaches a Claude Managed Agents call that she has seen only in the old code and in a cURL example. Her instinct is to keep the method name, adjust the casing and move on. That is guessing, and it is the wrong way to find TypeScript bindings.

Class, method, namespace and field names in `@anthropic-ai/sdk` should not be extrapolated from cURL request shapes or from another language's SDK. The same holds for behavior. The places to look are the TypeScript SDK repository and the relevant docs page.

Some common calls she can use as they stand: `client.beta.environments.create`, `client.beta.agents.create`, `client.beta.sessions.create` and `client.beta.sessions.events.send`. For any Managed Agents binding that she has not seen written in TypeScript, she looks it up in one of those two places before adding it to the quoting tool.